**Python SDK: which call extracts data into a Pydantic model?**

*Have a Pydantic class. Want Claude to fill it from text. Python. How?*

Use structured outputs, the Claude Platform feature that makes a response follow a schema sent with the request. Create an `anthropic.Anthropic()` client, call `client.messages.parse(...)`, and pass your `BaseModel` subclass as `output_format`:

```python
import anthropic
from pydantic import BaseModel


class Invoice(BaseModel):
    invoice_number: str
    customer_name: str
    total_amount: float


client = anthropic.Anthropic()
invoice_text = "Invoice #12345, Customer: Acme Corp, Total: $500.00"

response = client.messages.parse(
    model="claude-opus-5-6",
    max_tokens=4096,
    output_format=Invoice,
    messages=[
        {"role": "user", "content": f"Extract invoice data from: {invoice_text}"}
    ],
)

print(response.parsed_output)
```

Note that `output_format` receives the class `Invoice` itself. The other arguments name a model that supports structured outputs, set `max_tokens`, and carry the text to extract from. The extracted data arrives in `response.parsed_output`.